**Q: Auto-renewal clauses: which state laws does the claude-for-legal vendor-agreement-review skill cite?**

It names three. In its jurisdiction delta check, which tests playbook positions against the law that actually governs a contract, Anthropic's claude-for-legal vendor-agreement-review skill cites "CA GBL §17600-17606", NY GBL §527-a and IL 815 ILCS 601. According to the skill, these California, New York and Illinois provisions have specific consumer/B2B notice requirements for auto-renewal, and other states vary. The item carries the tag `[jurisdiction — verify]`, which means the citations and their application to a given contract should be verified before anyone relies on them.